When the suspected cause of a nonconformance is a process that has been drifting, the suspect parts are defined by a span of time. Both the start and the end of that span have to rest on evidence the plant actually has, not on whichever points would be convenient. The `ncr-writeup` skill in Anthropic's Claude for Manufacturing plugin applies this rule when it reasons outward from a cause to a scope.